**Embedding all tools at once**

One call is enough to produce vectors for an entire tool library in "Tool search with embeddings", the Claude Cookbook's Python recipe for semantic tool search. A list comprehension first runs the text-conversion helper `tool_to_text` over each definition in the `TOOL_LIBRARY` list. The full list of strings then goes to the all-MiniLM-L6-v2 SentenceTransformer model, whose embeddings come back normalized by default.

```python
embedding_model = SentenceTransformer("sentence-transformers/all-MiniLM-L6-v2")
tool_texts = [tool_to_text(tool) for tool in TOOL_LIBRARY]
tool_embeddings = embedding_model.encode(tool_texts, convert_to_numpy=True)
```

The method doing the batch work is `embedding_model.encode`, called with `convert_to_numpy=True`.